**Q: New to the Claude API. Can I make generation end when certain text shows up, instead of after some number of tokens?**

Yes, that is what stop sequences do. A stop sequence is a string that you specify, and generation halts when that string appears in the output. Stop sequences are the content-aware complement to `max_tokens`, which is a hard ceiling on how many tokens a single response can generate. One reacts to what is written, and the other reacts to a count.

The two work together in one request. In Anthropic's Python SDK, with `MODEL`, `system_prompt` and `messages` standing for your own values:

```python
r = client.messages.create(
    model=MODEL,
    max_tokens=4096,
    stop_sequences=["<CANNOT_REVIEW>"],
    system=system_prompt,
    messages=messages,
)
```

This call halts if `<CANNOT_REVIEW>` appears, while the 4,096-token ceiling remains as a backstop.